# Questions about who List Effective Spend Limits covers

**What does the endpoint report?**
List Effective Spend Limits is a Claude API endpoint in the beta organization API, called with `GET /v1/organizations/spend_limits/effective`. For each organization member, it gives the effective spend limit (the one that resolves for that member) and the amount spent so far in the period.

**Can a Claude Console organization use it?**
No. Support is limited to Claude Enterprise organizations. The endpoint defines the error code `organization_type_not_supported`, which comes with HTTP status 400 and appears in `error.details.error_code` in the response body.

**Which spend limit scopes refer to Claude Console?**
A scope is an object that says what a spend limit applies to, and two scope types are defined in terms of Console organizations. The `workspace` type picks out a single Console workspace by its `workspace_id`. The `usage_tier` type stands for the monthly cap that Anthropic derives from a Console organization's usage tier, or for a higher cap that Anthropic granted to the organization.

**Can the `usage_tier` cap be edited, and do its timestamps reveal changes?**
It is read-only. Its `created_at` and `updated_at` values are the time when the organization was created, so `amount` can change while `updated_at` stays fixed.

**How does an Enterprise administrator check only a few people?**
Pass the optional `user_ids[]` query parameter with each member's tagged user ID, in the form `user_...`. The report then contains only those members. One request takes at most 100 entries, so checking 250 named members requires three separate lists of IDs.